To keep all internal addresses off the proxy, Kwame pasted `10.0.0.0/8` into the proxy exception list for Claude's sessions. It changed nothing. He then added `*` to the end of the list, and traffic still went to the proxy.

Both results follow from how the agent, the Claude Code engine that runs sessions in Claude Desktop on 3P, reads `NO_PROXY`. IP addresses match literally, and CIDR ranges such as `10.0.0.0/8` are not supported. The `*` character disables the proxy entirely, but only when it is the whole value; inside a list, it is not a wildcard.

In the `env` block of Claude Code managed settings (Claude Desktop 1.44121.1 or later), Kwame should list each address individually, as in `127.0.0.1`, or name internal hosts with a leading-dot suffix such as `.example.corp`. A value of exactly `*` fits only if the agent should use no proxy at all.